**New to Claude Platform on AWS. I keep seeing "CCUs". Do I have to buy a block of them up front and top up when they run out?**

You don't prepay anything. CCU stands for Claude Consumption Unit, the unit in which Claude Platform on AWS denominates your usage. CCUs aren't prepaid credits, so you have no CCU balance to watch and no commitment to meet.

Billing runs through AWS Marketplace. Usage is metered every hour, and it is invoiced once a month in arrears, meaning after you have used it. The charge appears on your AWS bill.